After the platform team moved an internal tool to a new address, automatic sign-in from Claude began failing. Marek, who made the move, needs to find what broke.

The tool is an MCP server using enterprise managed authorization (auto-connect) with Claude-issued auth, where Claude issues identity assertions. In the Compliance API feed (`GET /v1/compliance/activities`), refused assertions appear on `mcp_server_managed_auth_token_exchanged` activities, and four `error_subtype` codes concern the authorization server:

- "audience_not_pinned": none is confirmed for the MCP server, for example because its URL was changed.
- "audience_changed": its issuer identifier is no longer the confirmed one.
- "audience_invalid": Claude does not issue assertions for that issuer identifier, for example because it is not a plain https URL on a public host name.
- "audience_anthropic_host": the issuer identifier is on a host Anthropic controls.

Marek finds "audience_not_pinned", which fits the address change. Unrecognized codes count as generic failures.